`startCloudRecording()` and `stopCloudRecording()` are the recording client methods that begin and end a cloud recording in the Zoom Video SDK for Web; the recording client comes from `client.getRecordingClient()`. Both are awaited, and the Zoom plugin's recording guide places each inside try/catch so that a failure is logged:

```javascript
try {
  await recordingClient.startCloudRecording();
  console.log('Recording started');
} catch (error) {
  console.error('Failed to start recording:', error);
}
```

The stop call follows the same pattern with `stopCloudRecording()`.